Where an Anthropic federation issuer's signing keys come from can be read from three String fields in the Anthropic Terraform provider's `anthropic_federation_issuer` data source. A discovery URL that differs from the issuer's `issuer_url` shows up in `jwks.discovery.discovery_base`. A directly given JWKS endpoint appears in `jwks.explicit_url.url`. JWK objects stored inline with the issuer are found in `jwks.inline.keys`.

```hcl
output "inline_keys" {
  value = data.anthropic_federation_issuer.idp.jwks.inline.keys
}
```